**Briefing: the markdown files behind Anthropic's on-call Claude**

Anthropic's Continuous Integration (CI) team runs an on-call agent on Claude Tag, the product that brings Claude into Slack channels. As engineer Sachin Malhotra described it in August 2026, the agent's standing instructions live in markdown files as skills, committed in a GitHub repository. That arrangement lets multiple teammates iterate on the instructions and manage changes as they do code. The contents include routing instructions, policies and a lessons-learned log that feeds a self-improvement loop.

**`oncall.md`** is a root file holding escalation criteria. Claude goes through it for every relevant alert in each alert channel to determine whether the matter can wait until morning or the on-call engineer should be paged. In Malhotra's example rule, a page goes out when the error rate is above 2% for longer than 5 minutes and it is not a known deploy window; otherwise the alert is written to `lessons.md`.

**`lessons.md`** logs every incident the team has resolved: what happened, the root cause, the fix and the gotcha worth remembering. Claude appends to it on its own. Each new investigation opens by reading the file, so recent events shape the first hypothesis.

**The investigation skill** steers the agents that carry out triage, namely an orchestrator and the executor subagents it launches. It comes with more detailed reference markdown files for each bug class. Malhotra built one such skill, 617 lines long and covering shadow divergence bugs, by troubleshooting with Claude turn by turn during an incident and then having Claude create the file from that experience.